**Q: Zoom Meeting SDK on Linux. How do I init it, and how do I tear it down?**

The bot example in the Zoom plugin's Meeting SDK Bot (Linux) guide, found in anthropics/knowledge-work-plugins, fills an `InitParam` with the web domain, the language and a logging flag, then passes it to `InitSDK`. Any result other than `SDKERR_SUCCESS` ends the program.

```cpp
InitParam initParam;
initParam.strWebDomain = "https://zoom.us";
initParam.emLanguageID = LANGUAGE_English;
initParam.enableLogByDefault = true;

SDKError err = InitSDK(initParam);
if (err != SDKERR_SUCCESS) {
    cerr << "InitSDK failed: " << err << endl;
    return 1;
}
```

Teardown happens after the event loop returns at the end of the meeting. The example cleans up the bot object first and the SDK second, and the SDK function is spelled `CleanUPSDK` with a capital "UP":

```cpp
bot.cleanup();
CleanUPSDK();
```